The Claude IP allowlist covers both MCP tunnel token types in Claude Enterprise, connect tokens and setup tokens, whenever an organization has such a list. Someone with the Owner or Primary Owner role adds the egress address of each cluster, host, or forward proxy. Leaving an address out has one of two results: setup fails with 403, or the tunnel client logs `HTTP 403 Forbidden`.